Mei is reviewing a teammate's pull request for a menu-design tool built on the TypeScript Claude Agent SDK. The tool shows restaurant owners small visual samples of each layout that Claude proposes. She wants to know what kind of markup reaches their code, and whether it arrives with script blocks or stylesheets inside it.

The samples come from the `AskUserQuestion` tool, which Claude uses for clarifying questions, with HTML previews switched on:

```ts
toolConfig: { askUserQuestion: { previewFormat: "html" } }
```

Under `previewFormat: "html"`, Claude generates a styled `<div>` fragment for an option's `preview` field. The SDK strips `<script>` and `<style>` tags from it before the app's callback sees it. Mei should therefore expect a fragment without those two kinds of tag. Anthropic's AskUserQuestion HTML previews demo still sanitizes the preview HTML with DOMPurify in the browser when rendering it.